The stakeholder-summary skill, part of the commercial-legal plugin in Anthropic's claude-for-legal repository, caps the action checklist in a contract summary at three items. Its reasoning is that wanting a fourth means the first three aren't tight enough. If the summary's one-line close needs a third paragraph, that material should be folded into the checklist instead. Writing past 200 words, the skill says, means including detail the stakeholder doesn't need, since they have the review memo for that.